Sailors text a marina's number to ask about tides and berth availability, and each text fires a Python function. The developer wonders what that function should call, and where it learns which assistant to use.

In Claude Managed Agents, the call made on every invocation is `sessions.create(agent={type:..., id: ID})`. A session is one stateful interaction with an agent, the persisted configuration of model, prompt and tools. The ID comes from a setup step that ran `agents.create()` once and saved the `agent_id` to config, an environment variable or a database.

With the ID in an environment variable, and `client` as the Python SDK client, the function can also pass the ID directly through the beta namespace:

```python
session = client.beta.sessions.create(
    agent=os.environ["AGENT_ID"],
    environment_id=os.environ["ENVIRONMENT_ID"],
)
```

`environment_id` names the template for the container where tools run. `agents.create()` never appears in this function.